**So I keep having Claude build spreadsheets for me and then hunting around for them. Can I just get them in my own reports folder?**

Yes, with two steps. In Claude Desktop on Claude for Government, attach your reports folder to the Cowork task, then ask Claude to save the files there. Cowork is the mode for longer tasks that work with a local workspace folder.

Both steps matter. The shell commands Claude runs execute in a sandbox virtual machine, and on your device they can write only to folders you attached and to the task's working folder, which sits inside the application data directory. Once your folder is attached, a request like "save the finished spreadsheet in the reports folder I attached" tells Claude where you want the result.